**Keeping schemas within JSON Schema for Claude Opus 5.6**

A strict tool definition or structured outputs schema that ran without complaint on Claude Opus 5.5 can draw a 400 error from Claude Opus 5.6. One thing to look for is a keyword that JSON Schema doesn't define, since most of those are rejected by the newer model. The remedy is to delete the keyword or put something else in its place. A typical candidate for this cleanup is `nullable`.